At a bistro, the ordering assistant follows service instructions that stay put for months and draws on a menu document replaced every day. Swapping the menu currently throws away the reuse of both.

Multiple prompt cache breakpoints on the Claude Messages API let sections with different update frequencies be cached independently, and they give explicit control over what is cached for cost optimization. Each section gets its own `cache_control` marker, with the stable one first, in the `system` argument of the Python SDK's `client.messages.create`:

```python
system=[
    {"type": "text", "text": "[service instructions]",
     "cache_control": {"type": "ephemeral"}},
    {"type": "text", "text": "[today's menu]",
     "cache_control": {"type": "ephemeral"}},
]
```

A change invalidates its own segment and everything after it, so a new menu leaves the instructions segment valid. The pattern suits retrieval-augmented generation (RAG) applications with large document contexts, agent systems with multiple tools, long-running conversations, and apps that optimize prompt parts independently.